An engineer at a ticket-resale site copies a colleague's spend-report script, which authenticates with an admin key. Her own team runs Claude through Claude Platform on AWS, and she needs to know what to change so the report covers everything.

The beta Usage and Cost Analytics API offers both its usage and cost endpoints on Claude Platform on AWS, with three differences:

- **Address and credentials:** requests go to the Claude Platform on AWS base URL and use that platform's authentication. An Admin API key isn't used.
- **Permissions:** AWS IAM authorizes the calls through two actions, `ListAccountUsage` and `ListAccountCost`.
- **Scope:** a request sees only those workspaces that live in the AWS region of the endpoint it was sent to.

Because of the third point, her script loops over the regions, calls each region's endpoint, and combines the results into an organization-wide figure.